Unwanted agents and environments from the `docker/`, `docker-memory/`, `archil/` and `openshell/` demos would be created if a reader of anthropics/claude-quickstarts set up the webhook demo from `self-hosted-sandboxes/`. The cause is that the `ant` CLI's apply command walks whatever directory it receives, and that parent directory contains those four demos. To create just the webhook demo's agent and environment, its README says to stay in `webhook-demo/` when running `ant apply .`.